`[review — strategic call]` is the marker placed on a note to the sender when a demand letter contains a weak argument, for instance one resting on ambiguous contract wording, facing contrary authority or stretching a damages theory. The note says why the point is weak and offers a choice: reframe it and press on, abandon it for a stronger claim, or retain it as a hook in hedged terms. Claude is told to raise this flag by demand-draft, a skill in the claude-for-legal litigation-legal plugin.